Typing → or ⟹ is not an accepted way to draw an arrow in a finished pitch deck. Whenever a slide uses an arrow or other flow indicator, it is built as a real shape object, either with the shape tools in PowerPoint or as an XML shape element. That rule is part of the formatting standards of the pitch-deck skill in the Pitch Agent plugin (Anthropic's anthropics/financial-services repository), which point to `xml-reference.md#arrow-shapes` for the XML approach.